`ANTHROPIC_FEDERATION_RULE_ID`, `ANTHROPIC_ORGANIZATION_ID`, and `ANTHROPIC_IDENTITY_TOKEN_FILE` are the three variables that the Anthropic Terraform provider reads for workload identity federation, one of its ways to authenticate. With the default `platform`, they are fifth in the provider's credential order. The provider's docs say that a CI (continuous integration) pipeline should use a federation profile instead of these variables.